A small catering business has no Kubernetes cluster; it runs the Claude Enterprise MCP tunnel stack with Docker Compose. The owner's developer needs the proxy to verify the HTTPS menu-planning server with an in-house certificate authority (CA) bundle, but a colleague's notes mention only `values.yaml`.

Those notes describe Helm. On Docker Compose, the `mcp-proxy` fields go in `config/mcp-proxy.yaml`, and `upstream` sits at the top level of the file. The file already has an `upstream` key for address ranges, so the new lines join it instead of opening a second one:

```yaml
upstream:
  allowed_ips:
    - 10.0.0.0/8
  tls:
    ca_file: /certs/kitchen-ca.crt
```

To make that example path exist in the container, the developer adds the bundle as a read-only bind mount on the `mcp-proxy` service, then applies the change.